**`client.beta.memory_stores.create` (Anthropic Python SDK)**

The `client.beta.memory_stores.create` method makes a new Claude Managed Agents memory store, a place for files that persist across sessions. It is called with a `name` and a `description`, and the returned object's `id` is what a session later uses as `memory_store_id` in its `resources` list. Memory stores are part of the Claude Managed Agents public beta, so the API may change before general availability.

```python
catalog = client.beta.memory_stores.create(
    name="Product Catalog Notes",
    description="Current promotions, sizing guidance, and stock notes.",
)
```